Create Plugin Version is the Claude Plugins API endpoint at `POST /v1/organizations/plugins/{plugin_id}/versions`. It adds a version to an organization-owned Plugin by uploading that version's files. The path parameter `plugin_id` is the Plugin's ID, which carries the prefix `plugin_`. Only Claude Enterprise organizations can call it; Claude Platform (Claude Console) organizations and organizations with HIPAA readiness enabled cannot.

```bash
curl https://api.anthropic.com/v1/organizations/plugins/$PLUGIN_ID/versions \
    -H 'Content-Type: multipart/form-data' \
    -H 'anthropic-version: 2026-10-21' \
    -H "Authorization: Bearer $ANTHROPIC_API_KEY" \
    -F 'files[]=@/path/to/file'
```